`~/.anthropic/` is the directory where the Anthropic Computer Use Demo's Docker container stores settings such as the API key and the custom system prompt. Mounting the directory makes those settings persist between container runs. The mount is one flag in the `docker run` command, linking the host's `$HOME/.anthropic` to the container's `/home/computeruse/.anthropic`:

```bash
-v $HOME/.anthropic:/home/computeruse/.anthropic
```